The support lead at a home-brewing supply store wants a small web page that shows which automated assistants exist and which runs they have had, with no ability to change anything. Until now the developer has been pasting lists into chat by hand.

Those assistants are Claude Managed Agents on Claude Platform on AWS, so a role holding four read actions in AWS IAM can feed the page:

```text
aws-external-anthropic:ListAgents
aws-external-anthropic:GetAgent
aws-external-anthropic:ListSessions
aws-external-anthropic:GetSession
```

`ListAgents` authorizes `GET /v1/agents`. `GetAgent` authorizes `GET /v1/agents/{id}` and also the version list at `GET /v1/agents/{id}/versions`. For sessions, `ListSessions` covers `GET /v1/sessions` and `GetSession` covers `GET /v1/sessions/{id}`. CloudTrail classifies all of these calls as Data events, its category for high-volume, data-plane operations, so the page's requests are classed as Data events and not Management events.